Making Claude less likely to stop early was the aim of a hook change in Anthropic's agentic coding tool, Claude Code. Some hook authors phrase a hook as an instruction, such as "Carry on if the build is broken". The judging of hooks written that way was improved for the `prompt` hook type on two events, Stop and SubagentStop. Version 2.1.294 is the release that carried this improvement.